May 2025 and August 2025 both mark limits on the knowledge of Claude Opus 4.5, and they mean different things. Through May 2025 the model's knowledge is at its most extensive and reliable, so that month is termed the reliable knowledge cutoff. August 2025 is the training data cutoff. As for modalities, a prompt to Claude Opus 4.5 can contain images as well as text, and the response comes back as text.